**I want to smoke-test my new Atlas model API key from the shell before writing any code. Does Voyage AI take the key in a header?**

Yes, as a bearer token in the `Authorization` header. Send JSON to the embeddings endpoint of the Atlas Embedding and Reranking API:

```bash
curl https://ai.mongodb.com/v1/embeddings \
  -H "Content-Type: application/json" \
  -H "Authorization: Bearer $VOYAGE_API_KEY" \
  -d '{
    "input": ["Sample text 1", "Sample text 2"],
    "model": "voyage-4",
    "input_type": "document"
  }'
```

Export `VOYAGE_API_KEY` first so the shell can fill it in. In the body, `input` lists the strings to embed, `model` names the Voyage AI model, and `input_type` marks these strings as documents. The reply is a JSON object with the embeddings and the token usage. A key scoped to a geography uses that geography's endpoint instead of `ai.mongodb.com`.